**Environment variables in hooks on an SSH host**

*Q: My plugin's cleanup hook deletes files under a path stored in an environment variable that I set on my Mac. Is it safe when the plugin is used in a Claude Desktop SSH remote session?*

A: It can be dangerous. Copied plugin hooks run with the host's environment, not your device's. If the variable is set only on your device and Claude Desktop doesn't send it, the hook sees an empty value on the host.

A hook that deletes or writes under that path may then delete or write other files instead of the ones you meant. Don't assume that a device-only variable has a value when the hook runs remotely.